No workload can swap an identity provider's signed JWT for Claude API access until three things exist in the Claude Console: an identity to act as (a service account), a registered provider (a federation issuer), and a binding between them (a federation rule). Once they are in place, Anthropic uses them as trust rules to check each presented JWT. A JWT that passes earns a short-lived access token tied to one of the organization's service accounts. This validate-and-mint flow is Workload Identity Federation.